Between batches of sourdough, a bakery's staff go forty minutes or so without touching their production assistant. Each request carries the bakery's long formula book, and the Rust developer has been tempted to send dummy questions on a timer so the stored copy stays around.

Prompt caching in the Claude API offers a 1-hour TTL, or time to live, for a cache entry. In the Rust SDK (the `anthropic` crate, in beta), build the cache control from `CacheControlEphemeral::new()`, chain `.ttl(CacheControlEphemeralTtl::OneHour)`, and pass it where `CacheControl::ephemeral()` would otherwise go:

```rust
let system = TextBlockParam::new(formula_book)
    .cache_control(CacheControlEphemeral::new().ttl(CacheControlEphemeralTtl::OneHour));
let message = client.messages().create(params.system([system])).await?;
```

After a long gap, `message.usage.cache_read_input_tokens` shows how much of the request was read from the cache.